**Prospect Summary and Analyst Handoff compared**

The prospect-intake skill in Anthropic's Claude for Financial Advisors plugin builds two documents from the same consolidated account data, each for a different reader.

| | Prospect Summary | Analyst Handoff |
|---|---|---|
| Reader | The prospect, in plain English | The firm's analyst team; it stays internal |
| First part | Accounts in Scope: account types or registrations reviewed | Per-Account Line Items: the full consolidated detail |
| Second part | Holdings Snapshot: a high-level view by account | Data Quality Flags, called out per account or line item |
| Third part | Total Assets Under Review: the sum across all accounts | Inferred vs. Read |

The summary confirms "here's what we received and understood," and nothing more. It omits account numbers and any custodian internals beyond what identifies the account type, and it carries no asset mix or allocation commentary, no fees, and no performance or return claims. The handoff's line items include account type and custodian, each holding with shares or units, value, cost basis, fees, statement date and restrictions.

Under Inferred vs. Read, the handoff marks a figure as inferred when it was computed from other numbers or assumed from context, marks a figure from a prior conversation as from that conversation, and treats everything else as read-off-file by default. That marking is not unique to the handoff: it applies to every figure in all three of the skill's outputs, including the Prospect Summary and the What-to-Expect memo.

Neither document may contain a fabricated figure. A value that is illegible or missing is marked "— not shown on file provided", unless a meeting-intelligence tool captured it in an earlier conversation with the prospect, in which case it is used and labelled as from that conversation.